At Lena's logistics company, large refunds need a manager's sign-off, and managers sometimes answer hours later. Her prototype agent waits at a terminal prompt until someone types a verdict.

Claude Managed Agents supports a production pattern for this human-in-the-loop pause. Lena registers a webhook for `session.status_idled`. Her handler queues the case for a reviewer, and once the verdict is in, her application POSTs a `user.custom_tool_result` event so the session resumes. The data-tool handlers, the functions that query her database for the agent, are identical to those of the streaming version; only the trigger changes.

The result event in the Python SDK looks as follows, where `custom_tool_use_id` identifies the tool call being answered.

```python
client.beta.sessions.events.send(
    session_id=session.id,
    events=[
        {
            "type": "user.custom_tool_result",
            "custom_tool_use_id": custom_tool_use_id,
            "content": [{"type": "text", "text": json.dumps({"human_decision": "approve"})}],
        }
    ],
)
```